**Question:** I'm fixing a bug in the Anthropic C# SDK where the API rejects part of a request. Can I have the SDK move or drop that part so the call succeeds?

**Answer:** No. The CLAUDE.md contributor guide in the anthropics/anthropic-sdk-csharp repository says not to hoist, merge, reorder or drop parts of a request the caller built. Map inputs as-is and let the API reject what it doesn't support. The caller then gets an actionable 400 error instead of a request whose meaning silently changed.

The guide treats protocol translation differently. When the platform adaptation handlers put `model` into the URL, or move `anthropic_version` and `anthropic_beta` into the body, that counts as mapping and not as rewriting.